**Q: Our debug logs used to capture Haiku's reasoning. After the move from Claude Haiku 4.5 to Claude Haiku 5.5 that column is blank. Did thinking get turned off?**

A blank column doesn't mean that thinking was turned off. Adaptive thinking, where the model determines when and how much to think, is on by default for Claude Haiku 5.5. What changed from Claude Haiku 4.5 is visibility: Claude Haiku 5.5 omits the thinking text from responses by default.

To get something for your logs, set `thinking.display` to `"summarized"` in the Claude API request. The response then includes summarized thinking. When you log it, find the `thinking` blocks by their `type` field, not by their position in the response.